**Q: I'm drafting the email that invites a customer to apply for zero data retention with Anthropic. What do I send, and in what order?**

A: Send two messages. First share the guide called "Apply from a vendor's link" so the end customer can gather what the application asks for. When they're ready, create an enrollment link for their Claude API user profile and send it. This is step 4 of the end-customer zero data retention (ZDR) application path. Mention that only an admin of their Anthropic organization can apply, and that a customer with no organization creates one from the link. A customer that Anthropic already approved links the user profile and doesn't apply again. Send links only to customers who need ZDR and meet the eligibility conditions.